# Case study: preparing a recorded Claude Code workshop

Kenji plans to record a Claude Code tutorial for a Japanese-speaking audience, using iTerm2 and Claude Code 2.1.2. His preparation touches four areas.

**On-screen identity.** The `IS_DEMO` environment variable fits a recording. It was added in version 2.1.0 (January 7, 2026) to hide email and organization from the UI, with streaming and recording as the intended uses.

**Response language.** Kenji wants Claude to answer in Japanese throughout. The `language` setting, also from 2.1.0, configured Claude's response language:

```text
language: "japanese"
```

**File picker.** Typing @ in the prompt brings up a picker for mentioning files, and Kenji will use it often on camera. The 2.1.0 release added `respectGitignore` support in `settings.json`, giving per-project control over how that @-mention file picker behaves. He can set it for the tutorial repository alone.

**Keyboard flow.** Viewers who follow along in iTerm2, WezTerm, Ghostty or Kitty need no terminal configuration segment for Shift+Enter, since 2.1.0 made it work in those four terminals without modifying their configs. During the part on plan mode, where the approach is settled before editing, Kenji demonstrates Shift+Tab. That shortcut came in 2.1.2 (January 9, 2026) and quickly selected the "auto-accept edits" option.

His opening slide lists 2.1.2 as the version to have, because the Shift+Tab shortcut for plan mode was the latest of these features to arrive.